An admin who looks through the console's left navigation for the place to connect a gateway, AWS role, Google Cloud identity, or authorization server to Claude Tag may find no such entry. One cause is the organization's compliance configuration, because organizations whose configuration excludes the feature don't see the page at all. Where the feature isn't excluded, the entry sits beneath **Claude Tag** and is labeled **Federated agent access**.